**Model Garden: requesting Claude models for Claude Code**

The Model Garden of Google Cloud's Agent Platform (formerly Vertex AI) is where you request access to the Claude models that Claude Code will call through your Google Cloud project. Open https://console.cloud.google.com/vertex-ai/model-garden, search for "Claude", and submit an access request for each model you want, for example Claude Sonnet 4.6. Then wait for approval, which may take 24-48 hours.